Two networking requirements land on the developer of a museum audio-guide generator at once. Requests for exhibit scripts must be sent to an internal test server at a different address than usual, and the lab machine can only get out through a proxy.

The Anthropic Python SDK handles both when the client is constructed. `base_url` sets the address that requests go to, and `http_client` receives a `DefaultHttpxClient` carrying the proxy address:

```python
from anthropic import Anthropic, DefaultHttpxClient

client = Anthropic(
    base_url="http://my.test.server.example.com:8083",
    http_client=DefaultHttpxClient(proxy="http://my.test.proxy.example.com"),
)
```

Both names are imported from `anthropic`. `DefaultHttpxClient` is the right wrapper because it retains the SDK's default timeouts and connection limits; a raw `httpx2.Client` should not be used here, and a client from the `httpx` package never should. If the address should stay out of the code, the `ANTHROPIC_BASE_URL` environment variable is the alternative to the `base_url` argument. Async code uses `DefaultAsyncHttpxClient`.